# Study notes: Claude for Legal agents near a product team

Three plugins in Anthropic's Claude for Legal repository have agents that deal with launches, AI features and the software inside a product. A useful way to remember them is by what each one measures against or looks for.

**Measured against something of the user's**

The "Is this a problem?" Triage in `product-legal` pattern-matches the user's calibration, and it is meant to give a fast answer to the quick Slack question (`/product-legal:is-this-a-problem`). In `ai-governance-legal`, the AI Use Case Triager holds proposed AI use cases up to the user's registry and classifies them (`/ai-governance-legal:use-case-triage`). The yardstick for the OSS Compliance Checker in `ip-legal` is the user's deployment model, against which it classifies open source licenses (`/ip-legal:oss-review`).

**Defined by a list of terms to read**

- Vendor AI Reviewer (`/ai-governance-legal:vendor-ai-review`) goes through vendor AI terms for training-on-data, liability, model-change and policy gaps.
- IP Clause Reviewer (`/ip-legal:ip-clause-review`) covers assignment, ownership, license grants, warranties and indemnities.

**Defined by scope or schedule**

The AI Impact Assessor (`/ai-governance-legal:aia-generation`) runs an AIA, an AI impact assessment, across whichever regimes are in scope. Launch Watcher in `product-legal` is a scheduled agent rather than a command. It watches the launch tracker for upcoming launches that need legal review.

Each practice-area plugin in the repository is built around a cold-start interview that learns the user's playbook and a `CLAUDE.md` practice profile that every skill reads from. All outputs remain drafts for attorney review.